**Carrying intake risks into the demand-letter checklist**

Risks recorded at intake are put back to the user before a demand letter is written. Will anything on the privilege-filter list show up in the letter? For each listed admission risk, has the wording been controlled or removed? Could the demand unintentionally satisfy or accept a separate claim, the accord-and-satisfaction problem? These three questions open the seven-item pre-draft gate of `demand-draft`, the demand-letter skill that Anthropic includes in the litigation-legal plugin of its claude-for-legal repository.